Amazon Bedrock offers compaction with preserved thinking in beta through the Messages API, but on just four Claude models: Claude Fable 5.1, Claude Opus 5.5, Claude Sonnet 5.5, and Claude Haiku 5.5. The capability lets thinking blocks stay valid in conversation turns kept after a compaction block, which is the summary that the API writes to replace older messages.